**Q: `/install my-plugin` in Claude Code → `Unknown command: /install`. Help?**

`/install` isn't a Claude Code command. It is one of several plugin command spellings people pass around that Claude Code doesn't have. Installing in a session is done through `/plugin`, so type this at the Claude Code prompt:

```text
/plugin install <plugin>@<marketplace>
```

Put the plugin's name before the `@` and the marketplace after it. A marketplace is a catalog Claude Code installs plugins from. If you're at a shell prompt and not in a session, the command to use is `claude plugin install <plugin>@<marketplace>`.